Members of a Claude Enterprise organization may be unable to start Claude Code web sessions although an owner enabled the product, and their pull requests may get no Code Review run. Claude Code Desktop may also begin disabled until an owner enables it for local sessions through **Organization settings** in claude.ai, on the Claude Code page. All three behaviors are expected once the organization uses a customer-managed encryption key (CMEK).